Lena designs screens for a book club's Android app, where moderators run video discussions and members take part. Her mockup shows a record button and meeting controls on every screen, and the developer asks whether the app should always turn them on.

The Android Join/Start Pattern says that it should not. In this example from the Meeting SDK skill of the partner-built Zoom plugin, in Anthropic's knowledge-work-plugins repository, recording and management controls are named as host-only features, and the app applies host-only features conditionally.

This is the third and last step of the start (host) flow. It follows the backend resolving the host token (`ZAK`) and a role-aware signature, and the app executing the start flow and explicitly validating host privilege errors. The join (attendee) flow has no such step. Lena revises the mockup so that the record button and management controls are conditional elements for the host of the Zoom meeting.